The `server_tool_use` object inside the `usage` of a Claude Messages API response holds a field called `web_search_requests`. Its value is the number of searches that the web search tool ran for that request. The object appears beside the token counts:

```json
{
  "usage": {
    "input_tokens": 6039,
    "output_tokens": 931,
    "server_tool_use": {
      "web_search_requests": 1
    }
  }
}
```

In this response, one search was run alongside 6,039 input tokens and 931 output tokens. Web search usage is charged in addition to token usage.